# Requirements Sheet: Automating Workspace Creation and Archiving on Claude Platform

Automation that creates a workspace for each short-lived environment fits the purpose of workspaces: they keep environments, projects, or teams separate within one organization that still has centralized billing and administration. The job should meet these requirements.

**R1. Count only what counts.** The default maximum is 1,000 workspaces per organization. Archived workspaces are excluded from the count, and so is the default workspace, the built-in one that every organization has.

**R2. Recognize the limit error.** Creating a workspace while at the maximum returns:

```text
400  Workspace limit reached
```

The job should report this error to an operator. When the organization needs more workspaces than its maximum allows, the operator contacts the account team.

**R3. Keep the Claude Code workspace out of archive runs.** Anthropic creates this workspace for members who sign in to Claude Code with a Claude Console account. Archiving it disables Claude Code sign-in through Console billing for the whole organization.

**R4. Do not run the job on a Claude Code key.** Unlike a workspace key, a Claude Code key stops working when its owner is removed from the Claude Code workspace or the organization.

**R5. Label the default workspace consistently.** Its ID shows up in the `anthropic-workspace-id` response header, in the `scope` field of a Developer API key scoped to it, and in Usage and Cost Analytics API reports. Reports from the legacy Usage and Cost API are the exception and show `null` as its `workspace_id`, so any cost summary built on them needs to handle that value.